L1 metrics, also called health indicators, are a tier of the product metrics hierarchy in the metrics-review skill, part of the product-management plugin in Anthropic's knowledge-work-plugins GitHub repository. The skill defines them as the 5-7 metrics that together paint a complete picture of product health. They map to the key stages of the user lifecycle, which the skill lists as acquisition, activation, engagement, retention, monetization and satisfaction.